The content-strategy skill in Anthropic's Small Business plugin has a seasonality step with three parts. If the owner shared seasonal patterns, Claude weights its recommendations against them. For categories without strong user data, Claude uses industry benchmarks, and the skill's example is "Q1 is strong for tax services". Claude also flags products that should ramp up or down in the next 30 days based on seasonal patterns.